In Anthropic's Small Business plugin, the contract-review skill's SaaS example assigns a yellow flag (negotiate if possible) to this clause: "Vendor may terminate this Agreement immediately upon Customer's material breach." The example raises three concerns. The customer gets no chance to fix the breach, the word "material" is not defined, and the customer could lose access to its data mid-project. It recommends a 15-day cure period, a span after written notice during which the customer can correct the breach.